**Auditing our roles on Claude Platform on AWS. Do the `Get*`/`List*` wildcards in the managed policies leak secrets? What configuration do they reveal?**

These four kinds of secret are never readable through the wildcards: vault credential secrets, webhook signing secrets, encryption key material, and the header values of telemetry destinations.

Plenty of settings and records are readable. A principal with `AnthropicReadOnlyAccess`, `AnthropicInferenceAccess`, or `AnthropicLimitedAccess` can read each agent, environment, vault, and webhook, along with every user profile in the account. It can see the ARNs and metadata of registered encryption keys, the organization's telemetry destinations, and the organization's usage and cost data. When the Compliance API is on, the organization's Activity Feed is readable as well.